Between 15 and 30 emails that the owner personally sent to customers and prospects, taken from Gmail or Microsoft 365, are rated the strongest evidence, by a wide margin, for learning how that owner writes when no voice profile exists yet. There is a precondition: mail from a different tenant would teach the wrong voice, so the mailbox must first be verified as the owner's, as laid out in `../../shared/tenant-scope.md`. These rules come from outreach-composer, a skill in Anthropic's Small Business plugin.